An analyst at a small investment firm delivers spreadsheets, not prose, and wonders whether any official documentation shows an agent producing a workbook that gets checked for quality. According to the example bank of the launch-your-agent skill, collected 2026-06-14, the Claude Managed Agents docs do. A financial analyst building a DCF (discounted cash flow) model in .xlsx is the running example of two pages.

The Outcomes page uses it as a rubric-graded spreadsheet deliverable, and the Skills page uses it with the `xlsx` skill. Reading both shows the grading side and the file-building side of one job. The quickstart uses a different default agent: a coding assistant that writes code, runs it and verifies the output file.